**Does every turn end with `session.files_synced`?**

*I'm treating that event as my end-of-turn marker on a self-hosted Claude Managed Agents server. Safe?*

No. The server sends `session.files_synced` when it finishes copying a turn's outputs, the files that an agent writes under `/mnt/session/outputs`. A turn that changed no outputs never produces the event, so code that blocks on it would wait forever. Use it after the turn ends, to learn that copying has finished, and give the wait a time limit, such as 5 minutes.

Two more conditions apply. File events like this one require `self-hosted-files-2026-12-09` in the `anthropic-beta` header, and they're in preview and subject to change.